**A fresh Access Transparency event showed up on our feed, and `GET /inclusion` gave me a 404 right away. Is the event missing from the log?**

A `404` at that moment can simply mean you asked too early. In the transparency log (beta, Claude Compliance API), an inclusion proof shows that an event sits at its position under a checkpoint, the signed statement of the log's size and root hash. Until a checkpoint covering that position has been published, the proof is unavailable and the endpoint answers `404`.

Anthropic publishes a new checkpoint each time the log grows, so the proof is normally ready very shortly after the event appears. Wait briefly and send the request again.